The CLAUDE.md contributor guide in anthropics/anthropic-sdk-ruby, the repository of the `anthropic` Ruby gem, states that generated files are safe to edit. Much of the SDK comes from a code generator, but new generator output does not overwrite custom changes. It is git-merged with them. The guide therefore tells contributors to fix things where they live, and it describes a collision between an edit and new output as "just a merge conflict".